Splitting an agent's long-lived notes into many small files is the recommended layout in Claude Managed Agents. Formatting rules might go in one file and project context in another, instead of everything piling up in a single document. There is a hard bound behind the advice, as no file may exceed 100KB. Each such text file in a memory store (public beta) is called a memory and is located by its `path`.